**`list[MessageParam]` and message literals after the SDK upgrade**

`list[MessageParam]` is still a valid annotation in the Anthropic Python SDK v2, and `BetaMessageParam` works in annotations as well, although both names are now unions of per-role types. A dict literal with an explicit role needs no edit:

```python
message: MessageParam = {"role": "user", "content": "Hello"}
```

The TypeScript SDK v1 behaves alike: `{ role: "user", content: "Hello, Claude" }` type-checks as it did before.